**Q: Got a prompt I can copy for an account health summary in Claude Cowork?**

Here is one written for an example account called Northwind. Swap in your customer's name:

```
From the usage data, open Zendesk tickets, NPS responses, and success plan for Northwind, write the account health summary to the account folder: call it red, yellow, or green with the reason in one or two sentences, then the two actions to take this week.
```

Point Claude Cowork at the account's working folder first, meaning the folder on your machine with the usage export, success plan and NPS responses. The prompt works without the Sales plugin, and it names the sources, the allowed ratings and the number of actions.